Dev works the front desk at a climbing and fitness club. His manager suggests letting an AI assistant answer questions about the club's bookings, and Dev has one worry before he agrees. He has seen a class schedule get scrambled by a careless edit, and he asks whether the assistant could change or delete a booking, or start looking at records before anyone has said yes.

The tool in question is the Movena plugin in the Claude marketplace, which connects Claude to Movena. Its listing addresses both concerns in one line: "Read-only, and only with your approval in Movena." Read-only means the connection is for looking things up and not for altering them, so asking about bookings or member check-ins does not edit them. The approval condition means the plugin works only with the user's approval, and the listing says that approval is given in Movena itself.